Malik's team at a travel startup reaches Claude through Claude Platform on AWS. A friend sent him a rename command for a connected bucket, but it uses a bearer API key and `api.anthropic.com`, while Malik has AWS credentials in his shell.

He needs the Claude Platform on AWS form of Update External Storage, the beta endpoint that renames External Storage, a bucket in the organization's own cloud account. It goes to a regional host, is signed with curl's `--aws-sigv4` and `--user` options, and carries session token and workspace headers:

```bash
curl https://aws-external-anthropic.$AWS_REGION.api.aws/v1/organizations/external_storage/$EXTERNAL_STORAGE_ID \
    -H 'Content-Type: application/json' \
    -H 'anthropic-version: 2026-10-21' \
    -H 'anthropic-beta: efs-2026-10-01' \
    --aws-sigv4 "aws:amz:$AWS_REGION:aws-external-anthropic" \
    --user "$AWS_ACCESS_KEY_ID:$AWS_SECRET_ACCESS_KEY" \
    -H "x-amz-security-token: $AWS_SESSION_TOKEN" \
    -H "anthropic-workspace-id: $ANTHROPIC_AWS_WORKSPACE_ID" \
    -d '{"display_name": "x"}'
```

If the storage's `provider_config.type` is `aws`, `EXTERNAL_STORAGE_ID` is the bucket ARN, `arn:<partition>:s3:::<bucket_name>`.